**How path prefixes organize the Zoom Meetings API**

The Zoom plugin in the GitHub repository anthropics/knowledge-work-plugins includes a REST API reference for the Zoom Meetings API, which mirrors Zoom's official API Hub OpenAPI document. Every path is relative to the base URL `https://api.zoom.us/v2`, and the first segment of a path usually signals what the operation acts on.

Paths beginning with `/users/{userId}` tie meetings to a user. Creating a meeting happens here, with `POST /users/{userId}/meetings` (operation ID `meetingCreate`). A `GET` on the same path lists meetings (`meetings`), and `GET /users/{userId}/upcoming_meetings` lists upcoming ones (`listUpcomingMeeting`).

Once a meeting exists, it is addressed as `/meetings/{meetingId}`. `GET` fetches it (`meeting`), `PATCH` updates it (`meetingUpdate`) and `DELETE` removes it (`meetingDelete`). Its status has a separate path, `PUT /meetings/{meetingId}/status` (`meetingStatus`).

Actions on a running meeting use `/live_meetings/{meetingId}`. In-meeting controls go through `PATCH /live_meetings/{meetingId}/events` (`inMeetingControl`). A live meeting message at `/live_meetings/{meetingId}/chat/messages/{messageId}` is updated with `PATCH` (`updateMeetingChatMessageById`) or deleted with `DELETE` (`deleteMeetingChatMessageById`). The same prefix holds `PATCH /live_meetings/{meetingId}/rtms_app/status` (`meetingRTMSStatusUpdate`), which updates a participant's Real-Time Media Streams (RTMS) app status.

Finished meetings are read under `/past_meetings/{meetingId}`. A `GET` on that path returns details (`pastMeetingDetails`), and four `GET` sub-paths return more specific data: `/instances` (`pastMeetings`), `/participants` (`pastMeetingParticipants`), `/qa` (`listPastMeetingQA`) and `/polls` (`listPastMeetingPolls`), which cover past instances, participants, Q&A and poll results.